Phones and tablets are not the primary target of the JIRA-like app specified for Anthropic's AWS re:Invent 2025 coding agent demo, but the layout still has to respond and function on them. Other goals concern speed and guidance: a first load under 2 seconds with instant loads after it, view changes under 200ms, complete operation from the keyboard alone, empty screens that point to a next action, and errors that tell the user something helpful and actionable. These targets come from the user-experience success criteria of the Canopy build plan in the archived repository anthropics/riv2025-long-horizon-coding-agent-demo.